Capitalizing "Sidekicks" and writing "Canvas 26" in place of "2026 Miro Canvas" are minor corrections, but they consumed an enormous amount of time when repeated across nearly 90 influencers. That was the bottleneck during three events in Miro's global event series, where the target was for all influencer content to go live within 48 hours. Fixes of this kind required no creative judgment, according to the person who managed the influencers, Miro's Influencer Marketing Manager Nicole Judson, who described the problem in Anthropic's Q&A on Claude Cowork at Miro.